On Monday morning, Dele finds the main branch build red. A browser test for the checkout page passes on some runs and fails on others, and he needs to know why before he touches anything.

The `kane-failure-triage` skill in the Kane CLI Agent Tests plugin, from the Claude marketplace, covers this case. It is meant to be used only when the user asks to fix, debug or triage a failing or flaky end-to-end, UI, browser, Playwright, Cypress or Kane CLI test, or a red build caused by one. Dele's request to debug the flaky checkout test qualifies. The skill's first move is to classify the failure. The plugin's listing adds that Claude triages failures without weakening the checks.